Pressing Esc or Up in a cloud session on Claude Code on the web could, from September 11, 2026, pull a waiting message out of the queue and put its text back in the message box. Removing the message from the queue directly had the same result. This held only while Claude had not yet read the message. Claude Code 2.1.269 introduced this ability to take back a queued message.